A developer named Tomás is building a desktop client that shows files fetched from a design team's server. His parser expects a single object with a text string. It works for the style guide but breaks on other replies.

Tomás's assumption does not match the Model Context Protocol (MCP) schema, version 2026-07-28. When a client sends `resources/read`, the server's `ReadResourceResult` carries its data in the required `contents` field, and that field is an array. Each item in it is one of two types, `TextResourceContents` or `BlobResourceContents`:

```
contents: (TextResourceContents | BlobResourceContents)[];
```

The union applies to every element separately. Tomás therefore rewrites his parser to loop over `contents`, even when it holds only one entry, and to handle either type for each item instead of treating all of them as text.